A custom tool that never had a permission policy set is treated as `always_allow` on a Managed Agents agent on Amazon Bedrock. Anyone reading such an agent with the public-beta Anthropic Terraform provider may therefore find no policy value for the tool. The documentation of the `anthropic_beta_bedrock_agent` data source puts it this way: "Can be absent when none was set, which means always_allow." The attribute it describes is `permission_policy` in the `tools.custom` nested schema.

```text
tools.custom.permission_policy
```